**My plan is to start sessions early and attach credentials later, once I know which service the user wants. Will that ordering work?**

That ordering fails in Claude Managed Agents (beta). Vaults, the stores that hold credentials for MCP servers and other services, are attached through `vault_ids`, and that field can only be set when the session is created. Session update doesn't accept it. The SDK docstring for the update field reads: "Not yet supported; requests setting this field are rejected".

Reverse the steps. Find out which service is needed, pick the vault or vaults that hold its credentials, and then create the session with `vault_ids` included in the create request.